**Our git-hosted marketplace for Claude Desktop on 3P has a credential. I assumed it gets reused to clone any plugin repo the catalog points to. Is that wrong?**

Yes, the reuse is narrower than that. When your marketplace lists a plugin from another repository, Claude Desktop uses the marketplace credential for that clone only if the plugin's repository sits on the same git host as the marketplace.

On a host that many organizations share, such as `github.com`, matching hosts isn't enough: the two repositories must also have the same owner. If your marketplace is `acme-corp/claude-plugins` on GitHub, another `acme-corp` repository is cloned with the credential, while a GitHub repository under a different owner is not.